**Q: What's different about self-hosting a sandbox on Claude Models on Google Cloud (Anthropic managed)? And is Google running the agent service there?**

Anthropic, not Google, operates Claude Managed Agents (beta) on that platform. The main difference in effort is the worker, the program that carries out the agent's bash and file tool calls on your machines. On Claude Models on Google Cloud (Anthropic managed), you write it yourself instead of running a prebuilt worker. Authentication differs as well: your worker uses the platform's credentials, with no environment key involved. Two feature limits also apply there. Memory stores work only for sessions in a cloud environment, and MCP tunnels aren't available with either environment option.